**Using `api_request` events to confirm recovery after an `api_error`**

An `api_request` event with no `request_status` marks a completed request in Claude Code's OpenTelemetry data, and it separates recovered sessions from stalled ones. Group events by `session.id`. A session counts as recovered if its main conversation has such an event later than the `api_error` event. Identify the main conversation by `query_source`: the value starts with `repl_main_thread` in an interactive terminal session and equals `sdk` in a `claude -p` or Agent SDK session.